Moving an integration to Claude Fable 5.2 or 5.1 means dropping any request setting that obliges the model to call a tool, since the Claude API responds to it with a 400 error under every thinking configuration. The same is true of Claude Opus 5.6 and 5.5, Claude Sonnet 5.6 and 5.5, and Claude Mythos 5.2 and 5.1. An alternative approach has to replace it on all eight. The rejected feature is forced tool use: `tool_choice` with type `any` or `tool`.